**Does every developer have to configure login for the self-hosted Claude Managed Agents console? I'd also like to poke at it on my laptop before we involve the identity team.**

Developers don't configure it. An administrator sets up sign-in for the console, the server's browser interface, once, in three steps:

1. Set up single sign-on, including the terminal login that lets developers log in from a terminal.
2. Serve the console over HTTPS.
3. Add the console's address to the application in your identity provider.

To confirm that the setup works, open the console and sign in.

For your laptop trial, there is a shorter path. To try the console on one machine instead, you can use the mock sign-in provider that comes with the release.